**Decision guide: does the Mapbox plugin match a project?**

A developer browsing the Claude plugin marketplace on claude.com can compare a project with the Mapbox plugin's listing by asking four questions.

**Does the application depend on location?** The plugin, which the company Mapbox made, is described as being for "building location-aware applications with AI." A project that works with places or geographic position fits that stated purpose.

**Which platform is the target?** The listing names patterns for four targets. A browser-based project corresponds to the web patterns, a mobile project to the iOS or Android patterns, and a project that builds an AI agent to the patterns for AI agent frameworks. A team that ships the same product on web, iOS and Android finds all three of its platforms among those named.

**What kind of work is involved?** Besides the platform patterns, the listing says that the plugin includes geospatial tools (tools for handling geographic data) and style management. A project that needs either of these has a matching item in the plugin's description.

**What form does the help take?** The plugin supplies Mapbox skills and MCP servers. Skills are packaged instructions for specific tasks, and MCP servers use the Model Context Protocol to connect an AI model to outside tools. A developer who installs the plugin is choosing this pairing of skills and servers from Mapbox.

The listing is at https://claude.com/marketplace/plugins/mapbox, and it carries a "View source" link to the plugin's code for anyone who wants to inspect it before installing.